Partway through a long session, an application may want Claude to work at a different effort level than the one it started with. The Claude Messages API supports this in beta: the application adds a message with `role: "system"` to the `messages` array and sets `output_config.effort` on that message. The carrier is the same kind of entry used for mid-conversation instructions, and the capability is named per-message effort.